Priya runs a small landscaping business and keeps her customer records in a customer relationship management system, or CRM, from MakeBox. She would like Claude to work with those records directly. The Claude marketplace lists a plugin for this: AI CRM by MakeBox. Its stated purpose is to "Work with an authorized CRM location through MakeBox MCP." Two conditions follow from that line. The CRM location has to be an authorized one, and the work passes through MakeBox MCP. To get it, Priya opens the AI CRM by MakeBox listing in the Claude marketplace and selects Add to Claude. The plugin bundles a connector, Makebox Crm, along with components such as ai-crm-overview, ai-crm-setup and ai-crm-operator.